**Q: My tech lead asked why our Claude agent code sends a "beta" header at all. What is it for, in plain terms?**

A beta header on the Claude API gives you access to experimental features and new model capabilities before they become part of the standard API.

The `managed-agents-2026-04-01` header is an example. It is the beta header for Managed Agents, and it is required when you use web domain restrictions there, that is, `allowed_domains` or `blocked_domains` lists on the agent toolset's `web_search` and `web_fetch` entries. That feature is in Beta in Managed Agents. In the Messages API, the same feature has Available status, and no beta header is listed as required for it.